**A trainer whose manual works in a chat but not in a shared reference space**

Oluwaseun attached an 80MB equipment manual to a Claude chat without trouble. Now he wants it available across many conversations, so he tries to add it to the Files section of a classic project, where files persist for later reference.

Classic projects in Claude have tighter size rules than chats. Each project file can be at most 30MB, compared with 500MB for a chat upload. Dividing the manual into sections under 30MB brings it within the limit.

He should also watch total storage. A classic project stores up to 10GB of files, and that figure includes copies Claude creates, such as thumbnails, so it covers more than the originals. These numbers are for classic projects only; the new version of projects has different limits.